**Text editor tool: four implementation steps**

The Claude API text editor tool (`str_replace_based_edit_tool`) runs in the developer's environment, and implementing it takes four steps. First, create helper functions for file operations: reading, writing and modifying files. Second, write a handler that processes each of Claude's tool calls according to its command type (`view`, `str_replace`, `create` or `insert`). Third, add security measures such as path validation. Fourth, extract the tool calls from Claude's responses and handle them.